**What does the request that trades Zoom's authorization code for tokens look like?**

It is a server-side POST to `https://zoom.us/oauth/token`. The Team Chat OAuth setup example in the partner-built Zoom plugin (anthropics/knowledge-work-plugins) gives it as Node-style pseudo-code:

```js
// POST https://zoom.us/oauth/token
// grant_type=authorization_code&code=...&redirect_uri=...
// Authorization: Basic base64(client_id:client_secret)
```

Three parameters are sent: `grant_type` with the value `authorization_code`, the `code` received at your redirect URL, and `redirect_uri`. The `Authorization` header uses the Basic scheme, carrying the client ID and client secret joined by a colon and base64-encoded. The exchange yields an `access_token` and a `refresh_token`.